**`SyncReportPageCursor` and `SyncPageCursor` in organization analytics (Anthropic Python SDK, beta)**

`SyncReportPageCursor` is the return wrapper for six beta `list` methods under `client.beta.organization.analytics` in the Anthropic Python SDK: those of `usage`, `cost`, `usage_report`, `user_usage_report`, `cost_report` and `user_cost_report`. `SyncPageCursor` is the wrapper for the other eight: `summaries`, `users`, `projects`, `apps.chat.projects`, `connectors`, `plugins`, `skills` and `artifacts`.

```python
client.beta.organization.analytics.usage.list(**params)
# SyncReportPageCursor[BetaAnalyticsUsageItem]
client.beta.organization.analytics.users.list(**params)
# SyncPageCursor[BetaAnalyticsUserActivity]
```